**Two different meanings of "over the limit"**

An editor-plugin author, Ines, shows one red banner, "Model limit reached", whenever a session goes over its window. She wonders whether that wording is always accurate.

It isn't always. Her plugin uses the TypeScript Agent SDK, where `SDKContextUsage` (exported from v0.3.232) is the structured `/context` report. Its `over_limit` object appears when `total_tokens` exceeds `raw_max_tokens`, and `over_limit.kind` distinguishes two cases:

- `hard_limit`: the window is what Claude Code believes to be the model's own limit, past which the API refuses requests.
- `compaction_window`: the window is a compaction-policy window, which may or may not coincide with the model's limit.

Ines can keep her model-limit wording for `hard_limit` and write a separate notice for `compaction_window`. Either value describes how Claude Code resolved the window, and neither one reports whether the API accepts the next request.